Eight tools whose names start with `prism_` belong to one contract deadline reader in the Claude plugin marketplace. Four of the names mention contracts: `prism_get_contract`, `prism_list_contracts`, `prism_review_contract` and `prism_unlock_contract`. The other four are `prism_upcoming_deadlines`, `prism_get_account`, `prism_buy_credits` and `prism_send_feedback`. An AI agent that shows these tool names is connected to Revalidata Contracts, a remote Model Context Protocol (MCP) server with OAuth sign-in.